To make use of Anthropic's Claude models, Amazon's Alexa+ needs a way to reach them. Anthropic's customer case study, titled "Claude and Alexa+", identifies which service provides that access. According to Anthropic, the connection between Alexa+ and Claude runs through Amazon Bedrock.